**Q: Does every employee have to add our MCP servers by hand in Claude Desktop on 3P, or can IT roll them out?**

IT can push them with `managedMcpServers` ("Managed MCP servers"), a managed-configuration key available since version 1.2581.0. Its value is an array of objects, one per MCP server. A server can be remote, reached over HTTP/SSE, or local, started by a stdio command.

Each entry can carry a `toolPolicy` that maps tool names to one of three values: `allow`, `ask`, or `blocked`. This fragment of an entry uses example tool names:

```json
"toolPolicy": {
  "read_ticket": "allow",
  "update_ticket": "ask",
  "delete_ticket": "blocked"
}
```

Broadly, `allow` pre-approves a tool (except in Code), `ask` requires approval for every call, and `blocked` removes the tool.